**I'm building a chatbot. Can it send users a personal link for Sign in with Claude, or have them paste the code back?**

Neither is allowed in Sign in with Claude (beta). The callback must reach the device that started the sign-in, and where it can't, as with a chatbot, you shouldn't start sign-ins there. Pasting isn't a workaround: never accept the callback's URL, or a code from it, pasted into the app.

A personal link is ruled out too. Don't begin sign-ins on a page that recognizes a chatbot's or app's user by something forwardable, such as a token in the page's URL or a code that the chatbot or app displayed. These rules apply whether the app handles the callback directly or opens your login page.